An agent at a veterinary-clinic software vendor kicked off a multi-step job soon after an upgrade, the job crashed, and now the team wants release 0.18.0 back with all its data intact. If that job was a dynamic workflow run, keeping the data is no longer possible on self-hosted Claude Managed Agents.

Releases 0.18.0 and earlier refuse the database after either of two events. One is that an agent has started a dynamic workflow run, and a failed run counts. The other is that all servers have had the `skills.store` setting at the same time, even if it was removed afterward.

An old release that refuses the database can't be redeployed, and the upgrade's migration can't be reversed. The vendor's way back is to restore the database backup, which loses everything written since that backup started.